**How far "Apply them all" reaches**

When a user consolidating plant data replies "Apply them all," the approval extends only to mismatch classes whose rule, count and example rows have already appeared in that conversation, because the user has read each of them. A blanket yes never reaches a class nobody has read, so that class gets its own presentation and question. Duplicate keys, orphans and genuine one-sided records stay untouched whatever the reply, since they are questions without an automatic fix. The `data-consolidate` skill in Claude for Manufacturing states these limits under the heading "A yes covers what was shown."